An acquisition advisory company has thousands of supplier agreements to get through before a deal closes. Its engineer has built a queue that hands files to reviewers one at a time, and the backlog grows faster than the reviewers can clear it. Hiring more readers would break the budget.

Wanting to review a high volume of documents efficiently and affordably is one of the key indicators for using an LLM such as Claude for legal summarization. Manual review at that scale is slow and expensive. Claude processes and summarizes very large amounts of legal text rapidly, which significantly cuts both the time and the cost. The capability is particularly valuable for due diligence, which is this company's case, and also for contract analysis and litigation discovery. The engineer can have Claude summarize the agreements in the queue.